**Code review: a gateway setup script for Claude Code under Claude Enterprise CMEK**

A pull request adds this shell script for developers in a Claude Enterprise organization that uses a customer-managed encryption key (CMEK):

```bash
# Route Claude Code through our LLM gateway.
# CMEK covers everything Claude Code sends.
export ANTHROPIC_BASE_URL="https://gateway.example.com"
```

**Comment 1: the second line overstates coverage.** The organization's key does encrypt Claude Code on the CLI, message content included. A custom `ANTHROPIC_BASE_URL` means that Claude Code connects through an LLM gateway or proxy, and in that arrangement CMEK does not apply to its operational telemetry. Remove the claim. If the team wants that telemetry off, use this version:

```bash
export ANTHROPIC_BASE_URL="https://gateway.example.com"
export DISABLE_TELEMETRY=1
```

**Comment 2: the description expects an automatic review.** Code Review is off under CMEK and doesn't run on pull requests. Claude Security (beta) is off as well, whatever the organization's settings say.

**Comment 3: the suggested fallback won't work.** The description sends developers to Claude Code on the web, where members can't start new sessions even after an owner turns the product on. Claude Code Desktop is an option for local sessions, but it is off by default until an owner enables it on the Claude Code page under **Organization settings** in claude.ai.

**Comment 4: "plugins are scanned at install" is wrong.** Skill and plugin security scanning can't be turned on in a CMEK organization, so skills and plugins are installed without a scan.

**Comment 5: complete the product list.** Besides the CLI, the key covers Cowork in Claude Desktop, Claude in Chrome, Claude Science (beta), and Office agents, including Claude for Outlook.